A developer building a property-management assistant wants a ping whenever the agent stops to ask before booking a plumber. He also keeps confusing two nearly identical strings in his code.

In Claude Managed Agents (beta), the webhook to subscribe to is `session.status_idled`. It fires each time a session goes idle, for any reason. Waiting for approval is one such reason, so a delivery does not by itself prove that an approval is pending, and his handler should look up the cause in the session's events.

The two strings belong to different things:

| Kind | Name |
| --- | --- |
| Webhook | `session.status_idled` |
| Session event | `session.status_idle` |

He uses the name ending in `idled` when subscribing to the webhook. When he filters a session's event list to learn why the session went idle, he uses the name ending in `idle`.